`serve`, a method in the rmcp crate for Rust Model Context Protocol (MCP) clients, performs only the legacy `initialize` handshake when used alone. Under that handshake a server cannot offer features of the `2026-07-28` protocol revision. One such feature is a tool `outputSchema` (the JSON Schema describing a tool's structured result) whose root is an array. A client that needs those features should replace `serve` with `serve_with_lifecycle` in `Auto` mode.

```rust
let session = config
    .serve_with_lifecycle(
        process,
        ClientLifecycleMode::Auto {
            preferred_versions: vec![ProtocolVersion::V_2026_07_28],
            legacy_version: Some(ProtocolVersion::V_2025_11_25),
        },
    )
    .await?;
```